# Troubleshooting: a Claude Code marketplace entry seems to have no effect

**Symptom.** You listed a plugin marketplace under `extraKnownMarketplaces` (or its alias) in a Claude Code settings file, yet the marketplace is missing or behaves as though part of your entry were absent.

**Cause 1: the folder is not trusted.** The key is valid in user, project, local and managed settings, but entries in a repository's `.claude/settings.json` or `.claude/settings.local.json` take effect only after you accept the workspace trust dialog for that folder. Claude Code gives no warning when it skips them, and this includes `-p` runs in the untrusted folder. Accept the dialog for the folder.

**Cause 2: the client is too old for the alias.** The spelling `additionalMarketplaces` works from Claude Code v2.1.232 onward, as does `allowedMarketplaces` for `strictKnownMarketplaces`. Earlier versions ignore both. Switch to the canonical key in any file that an older version reads.

**Cause 3: both spellings are in one file.** With `extraKnownMarketplaces` and `additionalMarketplaces` side by side, Claude Code takes the canonical value and disregards the alias, so entries written only under the alias are not used. If the alias has vanished from your file altogether, Claude Code may have rewritten it to `extraKnownMarketplaces` while updating the file.

**Cause 4: another file defines the same marketplace name.** Claude Code takes the whole entry from the highest-precedence file, and no field carries over from the other definition. A `source.headers` credential in one file therefore can't be paired with a URL that another file controls. Versions before v2.1.228 merged same-name entries field by field, so a setup that relied on inheriting fields such as `headers` now needs them written into the winning entry.